**Why 200K-context conversations miss idle compaction in Claude Code**

A Claude Code conversation on a 200K context window doesn't reach the 200,000 tokens that idle compaction requires by default, because auto-compaction runs first. As a result, it isn't summarized while you're away. A lower threshold lets these conversations qualify, and this settings.json entry drops it to 150,000 tokens:

```json
{
  "env": {
    "CLAUDE_CODE_IDLE_COMPACT_MIN_TOKENS": "150000"
  }
}
```

The entry sets `CLAUDE_CODE_IDLE_COMPACT_MIN_TOKENS`, the variable that defines the threshold.